Health Connect access in Claude for Android covers body measurements, sleep, and nutrition, provided the user grants permission. Body measurements are weight, height, body mass index, and body fat percentage. Sleep data consists of total sleep time, sleep stages, and time in bed. Nutrition includes calories consumed, macronutrients, hydration, and micronutrients if they are tracked. The access is read-only, so Claude cannot write or modify Health Connect entries. The feature is in beta for US users on Pro, Max, and Ultra plans with Android 14 or later.